The feature called mid-conversation system messages arrived on May 28, 2026 for Claude Opus 4.8. It let a request include a message with `role: "system"` inside the `messages` array, positioned after a user turn. Placement rules governed where such a message was allowed. The benefit concerned prompt caching: when instructions changed partway through a long-running session, prompt cache hits were preserved. Requests needed no beta header to use it.